**Q: I keep seeing "visual tokens" mentioned alongside Claude image limits. I thought only the pixel dimensions mattered?**

Both matter, and tokens usually matter more. Claude counts an image's cost as `ceil(width / 28) * ceil(height / 28)` visual tokens. A 1000x1000 image costs 36 * 36 = 1296, while 1200x1200 costs 43 * 43 = 1849. The cap is 4784 tokens on Claude 4.7 and later models and 1568 on all others, so that second image is downscaled on a pre-4.7 model even though 1200 px is well inside the 1568 px edge limit. For most photos and screenshots, the token cap is the limit that sets the resized size. The long-edge cap (2576 px or 1568 px) has to be met as well.